A person turns into the bottleneck when an agent writes the code and the evidence that it works arrives late, because someone then has to inspect everything the agent produced. The remedy is to hand Claude a check it can run itself, such as a test suite, a build or a screenshot diff, so that a session has examined its work before any human looks. The agent's steering configuration should get regression tests too, just as code does. Anthropic's AI-native SDLC playbook (August 21, 2026) places these recommendations in Stage 4, named Test.